**If I allowlist a site just so my Claude Managed Agents agent can fetch pages from it, does code running in the container stay cut off from that site?**

It does not. Under `limited` networking, the environment's `allowed_hosts` list governs both the sandbox (the container where the agent's code executes) and the `web_search` and `web_fetch` tools, which run on Anthropic's servers. Any host that you add for the sake of those tools is opened to the sandbox too.

```json
{
  "networking": {
    "type": "limited",
    "allowed_hosts": ["www.example.com"]
  }
}
```

Here `web_fetch` is allowed to retrieve pages from `www.example.com`, and the container can connect to that host as well. Review each new entry with both kinds of access in mind.